Kwame upgraded the `@modelcontextprotocol/inspector` package while a few server connections were still open. His next command failed with `daemon_version_mismatch`, and he suspects a broken install.

The error is expected behavior. `mcpdo`, the package's experimental MCP client, keeps connections in a background daemon, `mcpdod`, and compares releases with it. A daemon from another release of the package is refused with `daemon_version_mismatch`. The fix after an upgrade is to stop the old daemon:

```bash
mcpdo daemon stop
mcpdo connect my-server
```

The next command starts a fresh daemon. Since `daemon stop` closes every connection, Kwame reconnects the servers he needs. One exception applies: a daemon from a release older than the daemon token check fails with `daemon_unverified`, and `daemon stop` can't reach it. That one is ended with `pkill mcpdod`, or Task Manager on Windows.